**Where does Sonnet 5.6 fit as the advising model?**

*I figured a Sonnet could never advise an Opus, so I left `claude-sonnet-5-6` off the list for our Opus 4.7 agent. Was that correct?*

No, that pair is allowed. The Claude API advisor tool (beta) accepts `claude-sonnet-5-6` as the advisor (the tool's `model`) for nine executors (the request's `model`): `claude-haiku-4-5`, `claude-sonnet-4-6`, `claude-sonnet-5`, `claude-haiku-5-5`, `claude-opus-4-6`, `claude-opus-4-7`, `claude-opus-4-8`, `claude-sonnet-5-5` and `claude-sonnet-5-6` itself.

Your assumption does hold for the later Opus versions. `claude-sonnet-5-6` cannot advise `claude-opus-5-6`, `claude-opus-5-5` or `claude-opus-5`, and it cannot advise any Fable or Mythos executor. Those combinations return `400 invalid_request_error`. Where it is accepted, Claude Sonnet 5.6 returns encrypted advice as an `advisor_redacted_result`.